`name` and `description` on `workflow_run.created` label a dynamic workflow run in Claude Managed Agents (beta), and they follow different rules. The `name` has two possible authors: the model writes it, or the server assigns one. The `description` depends on the workflow, and it is `null` when the workflow gives none. Client types for this event should therefore treat the run's `description` as nullable. Both fields sit beside `workflow_run_id` and `phases` in the same payload.